Three things must be right for a usage report request on Claude Models on Google Cloud (Anthropic managed), made against the legacy Usage and Cost API's usage endpoint. The address is the organization-level base URL. Authentication uses Google Cloud credentials, and an Admin API key plays no part. The caller also needs IAM permission for the call, and the single predefined role that grants it is `roles/claude.admin`.